Years ago, a site reliability engineer wrote a small shell script that stands in front of the secure shell program, adds a few options, and sends the error messages to a log file. It sits first on everyone's `PATH`. Now colleagues on Macs and Linux machines report that Claude Desktop can't sign in to servers that ask for a password.

The redirection is the problem. With Claude Desktop 4.16336.0 or later on macOS and Linux, a wrapper script for `ssh` must leave `ssh`'s standard error untouched, or sign-ins that need a prompt fail in SSH remote sessions. The rule covers a script placed first on the `PATH` and a script named in the `sshClientPath` setting. He can keep the wrapper, but he must remove the part that captures, redirects, or filters standard error. Windows has a different rule: the wrapper must be an `.exe` file.